Darnell, who maintains a quoting app for a construction supplier, needs three things whenever Claude asks his code to do some work: which function to run, which arguments to pass, and a label for matching the result to the request.

The Claude API supplies all three in a `tool_use` content block, the part of a response in which Claude requests a tool call. The Claude Cookbook calculator tool recipe (April 3, 2024, Python SDK, code set to `claude-opus-4-1`) printed this one:

```python
ContentBlockToolUse(id='toolu_01BfnN4LKp7oPRgmRzWeYdBG', input={'expression': '15910385 / 193053'}, name='calculator', type='tool_use')
```

The `name` field (`calculator`) tells Darnell which function to call. The `input` object holds the arguments. The `id` labels this particular call and later goes into `tool_use_id` when the result is returned. The `type`, `tool_use`, distinguishes the block from text blocks. In Python he reads them as `tool_use.name`, `tool_use.input` and `tool_use.id`.